`review-pr-ci`, the CI review command in anthropics/claude-cookbooks, has a specific guideline for feedback on Jupyter notebooks: Claude should reference code snippets instead of cell numbers. The example it gives is "in cell with `data = pd.read_csv(...)`". The command's review template shows the same convention in a feedback item about a notebook file:

```markdown
- [ ] `notebook.ipynb` (in cell with `some_code = ...`) - Description
```